**I'm writing the on-call runbook for our Inference hooks server. What should it say about prolonged failures on our side?**

Describe the circuit breaker. When failures attributable to your AI security server (the HTTPS service returning verdicts for your Claude Enterprise organization) are sustained, the breaker trips and Anthropic stops contacting that server.

While it's tripped, your failure handling setting applies to every request. If the setting is to block, every request is blocked. If it's to allow, every request proceeds without inspection. The runbook should state which of the two your organization has chosen, since that determines what users experience.

For recovery, note that the breaker can reset automatically when your server returns verdicts again.